**Layout differences in the parallelization sample output**

The Claude Cookbook "Basic workflows" notebook (December 19, 2024; sample Python, not production code) shows output from four concurrent LLM calls with an identical prompt whose only formatting request was "clear sections and priorities". The layouts differed. The Customers and Suppliers analyses used high and medium priority headings, whereas Employees and Investors used "Priority 1", "Priority 2" and "Priority 3". Timeline ranges varied too: "Short-term" meant 3-12 months for Customers, 0-3 months for Employees and 0-6 months for Investors.